**Q: I'm new to the binder-gauntlet skill in the anthropics/life-sciences repository. Once it has finished checking my designed protein binders, what files should I expect Claude to hand back?**

Part C (Reporting) of the binder-gauntlet skill asks Claude for two outputs. The first is a markdown dossier, a written validation report that covers nine topics and follows the template at `references/dossier-template.md`. The second is one CSV of per-design results. That CSV is keyed by the binder's sequence, and the skill gives the reason: rows can then be joined to whatever table lists the designs. If your campaign already keeps its own table of candidates with their sequences, you can match the gauntlet's results to it on that column.